Placebo can be defended, under the clinical-trial-protocol skill in Anthropic's anthropics/healthcare repository, where no effective treatment exists or where it is added to standard care, while an active comparator rests on being the current standard of care or the regulators' preference. Going single-arm calls for a rare disease, a missing standard comparator, ethical considerations or regulatory precedent, backed by similar trials. Randomizing with a control is argued from its gold-standard status for efficacy, a regulatory requirement or ethics. Claude sets out these reasons in subsection 4.2, Scientific Rationale for Study Design.